**A permitted link that forwards to an excluded host**

Picture an agent in Claude Managed Agents (beta header `managed-agents-2026-04-01`) fetching a page on `docs.example.com`, which every list permits, where the page redirects to `ads.example.com`, which the organization blocks. The destination is held to the same standard as the starting URL: it must clear the agent's per-tool lists and the organization's list alike. Exclusion by any of them is enough for a `web_fetch` call to give the agent an error result. The organization's side of this check is its allowed or blocked domains for web fetch, set in the Claude Console.